The Workable MCP server connects an AI assistant to Workable and provides tools for retrieving employee, event, job and account data. On the Claude marketplace, the Workable listing names these:

```
get_employees
get_employee
get_events
get_event
get_jobs
get_job
get_account_custom_attributes
```

Employees, events and jobs each have a plural and a singular tool name. The seventh tool, which has no such pair in the list, concerns the account's custom attributes.